Suppose an admin wants Claude to use Gong in only some Claude Tag channels. That decision has to be handled before the connector is saved, because saving turns the credential on across all workspaces and channels immediately. This behavior applies to the first credential for a given service that is added from the Claude's connectors tab, found under Organization settings > Claude Tag.